# Decision guide: what to do with a new Managed Agents prompt version

Every update to a Managed Agents agent creates an immutable version on the server. Production sessions that are pinned, meaning created with an explicit version number, keep their current prompt until that number changes. The right next step for a new version depends on how it tested and how much is at stake.

**The version scored worse on a labelled test set.** Keep production on the old version. A regression can sit in one category while the rest look fine. In the Claude Cookbook prompt versioning tutorial of April 7, 2026, a triage agent with `claude-sonnet-5-5` as its default model received a v2 rule routing every mention of API usage, rate limits, quotas or request volume to `api-platform`. Three teams (`api-platform`, `auth` and `dashboard`) held at 5/5, and billing fell from 4/5 to 2/5. Billing tickets for a usage-billed API product talk about API usage too, so the rule reached too far.

**The idea behind the regressed version is still worth pursuing.** Nothing is lost by rolling back, since v2 remains on the server. Iterate on it while production stays on v1, or give it a small share of traffic as a canary.

**A fix is ready.** Create it as a new version, for example v3, and put it through the same evaluation and promotion process before production uses it.

**The agent is higher-stakes.** Avoid switching all traffic at once. Route a fraction to the new version, compare the outcomes, and promote fully afterward. The version number passed to `client.beta.sessions.create` in the Anthropic Python SDK then acts in effect as a feature flag:

```python
agent={"type": "agent", "id": AGENT_ID, "version": 3}
```